**Keeping the cache marker at the end of a growing conversation**

To have the latest turns of a Claude conversation cached without repositioning a marker yourself, apply the cache setting to the whole Messages API request instead of to one message. Send it on the tenth request just as on the first, because the API remembers no settings from earlier requests. In Python, that means this argument to `messages.create()`, next to `model` and `messages`:

```python
cache_control={"type": "ephemeral"}
```

The API responds by setting the marker at the end of each request. This mode is called automatic caching. One exception: on Amazon Bedrock (`bedrock-runtime`), models that lack automatic caching there return a 400 error for the top-level field.